**The runner and grader for my Claude app's eval are written, and nothing throws. Anything left before I kick off the paid run?**

Yes: audit them first. Code that doesn't crash can still be wired wrong, and you want to learn that before spending a full pass on it. The Claude API skill includes an eval audit checklist for this step. It takes minutes and catches most wiring bugs.

At minimum, send known-good and known-empty outputs through the runner plus grader, test any model judge with bad answers, trigger an API error on purpose to see how it gets recorded, and compare the noise in your small pilot run with the improvement you hope to detect. Start the full run once those checks look right.